To have Claude parse know-your-customer (KYC) documents and then check them against a rules grid, look to the add-on built for that task in Anthropic's financial services plugin repository. It is called operations. It sits alongside add-ons such as investment banking and fund administration, and all of them rest on the financial analysis core plugin, which you add first.